A media conglomerate's data team exports Claude usage records into a warehouse and keeps getting throttled. A developer creates extra keys and spreads calls across several subsidiaries and endpoints, expecting more throughput. The throttling continues.

The Claude Compliance API is limited to 600 requests per minute for each parent organization. That is one budget, shared across every key under the parent (Compliance Access Keys and the Admin API keys of all linked organizations) and across every `/v1/compliance/*` endpoint. Extra keys draw from the same 600, and exceeding the budget in a 1-minute window returns a 429 `rate_limit_error`.

A standalone Claude Console organization has no parent organization, so the 600-request budget applies to the organization itself and is shared across its Admin API keys. An integration that needs a higher limit should request it through the Anthropic representative.